`xhigh` is an effort level positioned above `high` and below `max`. Anthropic added it on Claude Opus 4.7 on April 16, 2026, and using it required no beta header. The level is tuned for long-running agentic and coding tasks, meaning work that lasts over 30 minutes and has a token budget in the millions.